A game developer's Claude Code plugin keeps an on/off switch and an upper limit in its per-project configuration. He wants the shortest correct way to read both in bash and test them.

The plugin-settings skill in Anthropic's plugin-dev toolkit reads boolean and numeric fields from the YAML frontmatter of a `.claude/plugin-name.local.md` file with just `grep` and one `sed`. It leaves out the extra quote-stripping `sed` that it uses for string fields. With the frontmatter already in `$FRONTMATTER`:

```bash
ENABLED=$(echo "$FRONTMATTER" | grep '^enabled:' | sed 's/enabled: *//')
MAX=$(echo "$FRONTMATTER" | grep '^max_value:' | sed 's/max_value: *//')
```

The two values are tested differently. A boolean is compared as a string, as in `if [[ "$ENABLED" == "true" ]]; then`. A number is compared numerically, as in `if [[ $MAX -gt 100 ]]; then`.